When two TRES Finance rollup rules share a wallet, asset key, platform and direction and their filters are not disjoint, both can lay claim to the same sub-transactions. The outcome stays predictable, according to the tres-rollup-rules skill in the TRES Finance plugin for Claude Code: rules are processed deterministically by their id, the primary key, and a contested sub-transaction is claimed by the same rule every time. Non-overlapping rules are still preferred. Overlap is reported as a note rather than a blocker, is not enough to drop a candidate, and is changed only when the user wants cleaner separation.